Organizational maturity and risk tolerance are the two factors to which Anthropic maps its tiered framework for securing AI agents. There are three tiers: Foundation, Advanced and Optimized. Together they make up a framework built on Zero Trust, the approach of trusting nothing, verifying everything and assuming that a breach has already occurred, and they appear in "Zero Trust for AI agents," the guide Anthropic published on May 27, 2026.